**Q: Zoom Rooms per-location settings: read and write endpoints?**

Location settings in the Zoom Rooms API live at `/rooms/locations/{locationId}/settings`, with `GET` for reading and `PATCH` for updating:

```http
GET https://api.zoom.us/v2/rooms/locations/{locationId}/settings
PATCH https://api.zoom.us/v2/rooms/locations/{locationId}/settings
```

The read operation has the ID `getZRLocationSettings`, and the update operation has the ID `updateZRLocationSettings`. They are separate from the location profile calls, which use the shorter path `/rooms/locations/{locationId}`, and from the settings of a single room at `/rooms/{id}/settings`. All of these are listed in `rooms.md`, the endpoint inventory in the Zoom plugin's rest-api skill in the anthropics/knowledge-work-plugins repository.